The text editor tool on Claude Platform is an Anthropic-defined tool, meaning that Anthropic supplies its schema. It lets Claude view, create and modify text files. A developer includes it in a Messages API request, and Claude can then help debug, fix and improve code or other text documents. With this tool Claude interacts with the files directly and gives hands-on assistance, where it would otherwise only suggest changes in its reply.